**We just received an organization-wide Claude API key, and I'm about to refactor all our cURL scripts around it. Any trap I should know about first?**

The common one is adding `anthropic-workspace-id` to every request without distinction. It seems safe, because a key scoped to the whole organization does require that header, with a `wrkspc_...` value, on Claude API requests such as calls to `/v1/messages`. Admin API requests are the exception: they refuse the header.

Sort your scripts into two groups before you refactor. Those that call the Admin API must leave `anthropic-workspace-id` out. All the others need this line when they use the organization-wide key:

```bash
-H "anthropic-workspace-id: wrkspc_..."
```

A shared list of default headers is the wrong place for it if the Admin API scripts read that list too.